**Reading the data handling status of Claude citations, cell by cell**

A feature on Claude Platform can be usable with a model without every data handling arrangement applying on equal terms. Citations, the feature that returns the exact document passages supporting each of Claude's claims, show the difference clearly. Their data handling status has two cells.

| Arrangement | Status for citations |
| --- | --- |
| Zero data retention (ZDR) | Eligible (restrictions apply to Covered Models) |
| HIPAA readiness | Eligible |

*The ZDR cell.* The word Eligible comes with a parenthesis. Citations qualify for zero data retention, but the models designated as Covered Models are subject to restrictions. A reader who drops the parenthesis turns a conditional status into an unconditional one.

*The HIPAA cell.* Here Eligible stands by itself. The Covered Models note sits in the ZDR cell, and copying it across to HIPAA misstates the table.

*The endpoint.* Both statuses come with a list of applicable endpoints, and that list has a single entry, `/v1/messages`.

*The relation to model support.* Citations are available on every Claude model, and that breadth invites a faulty inference: that any model producing cited answers also has ZDR without conditions. Model availability answers whether a request with citations enabled can run. The ZDR status answers a separate question, and its answer depends on whether the model is a Covered Model.

An accurate one-sentence summary keeps all of these parts: on `/v1/messages`, citations are eligible for HIPAA readiness and for zero data retention, and the ZDR eligibility carries restrictions for Covered Models.